**A job finishes while a request is still in flight**

Picture a data export that completes after the application has sent its "still running" result but before Claude's response has come back. The finished output has to wait for that response and then travel in the following message. Appending it right away as another `user` message fails to separate it from the earlier result, since neighboring `user` messages are merged by the Claude API. This is the async tools requirement that a response from Claude sit between two results for one call.